# Troubleshooting: a Managed Agents session is waiting, but no webhook arrived

This entry applies to webhooks in Claude Managed Agents (beta, header `managed-agents-2026-04-01`). The symptom is a session that makes no progress while your webhook handler has nothing to act on.

**Check 1: the handler matches event stream names.** A session's SSE event stream and its webhooks do not always use the same names. The stream says `session.status_idle`, and the webhook says `session.status_idled`. The stream says `session.status_running`, and the webhook says `session.status_run_started`. A handler that compares against the stream spelling never matches these two events.

**Check 2: the agent uses async tools.** An async tool call can wait for your answer while the session's status remains `running`. In that situation `session.status_idled` might never fire for the call. Watch the event stream and answer tool calls as they arrive there.

**Check 3: the session hit its budget.** A session that reaches its budget pauses and emits `session.budget_reached`. That event fires no more than once per budget value, so do not expect reminders. Setting a different budget arms it again. The amount is in cents, so "500" means $5.

**Check 4: the session is retrying.** `session.status_rescheduled` reports a transient error that the session is retrying automatically. It is not a request for input.

**Check 5: the session has ended.** `session.status_terminated` arrives after an unrecoverable error or after the session is archived.

When the session resumes, expect another `session.status_run_started`, since it is sent each time the status changes to `running`. A later `session.status_idled` means the agent wants something, for example a tool permission approval or the next user message.